Unless told otherwise, a Claude Managed Agents (beta) session clones a mounted GitHub repo at its default branch. To start the agent from one exact commit, give `{type: "commit", sha: "..."}`; to start from a particular branch, give `{type: "branch", name: "..."}`. Either object goes in the optional `checkout` field of the `github_repository` resource. This Python entry pins a commit held in `commit_sha`:

```python
import os

resource = {
    "type": "github_repository",
    "url": "https://github.com/owner/repo",
    "authorization_token": os.environ["GITHUB_TOKEN"],
    "checkout": {"type": "commit", "sha": commit_sha},
}
```